**Am I right that Balyasny picks models using its own finance tests instead of general benchmarks?**

Yes. Balyasny Asset Management tests new models on thousands of real-world financial tasks with verifiable outcomes, covering equities, macro and commodities. It does this rather than relying on general benchmarks or isolated demonstrations. Charlie Flanagan, the firm's Chief AI Officer, said in an interview Anthropic published on September 17, 2026 that the firm invested in robust evaluation systems years ago and that the investment has served it extremely well. He said it allows data-driven decisions about model choice and routing. Flanagan also offered a view beyond his own firm: he thinks all enterprises should invest in this kind of evaluation.